The Title is the top entry in an html-plan page, the single HTML page on which the html-plan community plugin presents a plan as a tree of claims. It answers the question "What is this?" On the page it is shown as a short name, and the user's own words appear with it under the label "Why". Three numbered levels follow the Title, each answering a further question about the plan.